**Can Claude Ship's review depth differ from one repo to another? And can we control what it complains about?**

Yes to both. Code Review, the reviewing agent in Anthropic's Claude Ship, has three review levels named quick, standard and deep, and the level is set by repo. One GitHub repository can run at the quick level while another runs at deep. Control over the findings comes from a file named `REVIEW.md`, which a team uses to tune what Code Review flags. The level and the file are the two adjustments to reach for.